**Q: Frontmatter makes me nervous. Will Claude get the layout of an Agent Skill's main file right if I only describe what I want in plain English?**

Yes, a plain request is enough. Claude models handle the Skill format and structure natively, so asking for a Skill gets you properly structured `SKILL.md` content (the Skill's main instruction file) with appropriate frontmatter and body. You can skip any special system prompt, and you don't need a "writing skills" skill either. After finishing a task together, a request can be as direct as: "Create a Skill that captures this BigQuery analysis pattern we just used. Include the table schemas, naming conventions, and the rule about filtering test accounts." Then review the draft for unnecessary explanations before testing it.